# How to run an "ideas first, build second" workflow with Claude Sonnet 5.5

Some products need a discussion stage before anything gets made, such as an assistant that proposes improvements to a repository and implements only the ones a maintainer approves. Claude Sonnet 5.5 needs to be told about that order. Its initiative depends on the request and on effort, the Claude API setting for how much it thinks. An open-ended request or higher effort can lead it past what was asked, and lower effort sometimes makes it check in before a coding task is finished. You can adjust both tendencies through the effort level and the system prompt.

**Step 1: hold the model at the ideas stage.** Given a loose request, Claude Sonnet 5.5 may begin producing a report, presentation, or video when suggestions were all you wanted. State in the request that you want ideas or a plan, or make it a standing rule:

```text
When the user asks for ideas, options, or a plan, give them that and stop. Don't start building or changing anything until they say to go ahead.
```

**Step 2: decide what the build stage may include.** Once approved, the requested change stays close to the ask, but Claude Sonnet 5.5 tends to bring along tests, docs, and small supporting files that follow the repository's conventions. This happens at all effort levels and increases as effort rises. Most teams are glad to have these files. If yours is not, add this paragraph to the system prompt:

```text
When the work the user asked for is done and checked, stop and report. Don't add features, tests, files, docs, or refactors that weren't asked for. If you think one would help, mention it at the end instead of doing it.
```

At `xhigh` and `max` effort, the paragraph cuts back the extras and yields smaller changes overall.